**Who AI Fluency for Scientists (beta) is for**

AI Fluency for Scientists (beta), a Claude Academy course, is aimed at working scientists in the life sciences. That audience covers bench, computational and clinical scientists. The course requires no prior experience with AI. Its lessons are short, at 2 to 7 minutes each, and most of them are hands-on exercises that the learner carries out in Claude.